**Confused: one colleague says `strict` is mandatory with Claude over the OpenAI SDK, another says it does nothing. Who's right?**

Both are, because the flag appears in two places and Claude's OpenAI SDK compatibility layer treats them differently. In `response_format`, `strict: true` is required: only `json_schema` with `strict: true` is accepted, and other values return a 400 error. In tool definitions, `strict` is ignored, whether it sits on `tools[n].function` or on an entry of the older `functions[n]` array.

The second case has a practical cost. Tool use JSON that comes back through the layer is not guaranteed to follow the schema you supplied. When tools need strict schema validation, call the native Claude API and use structured outputs.